Two organizations in two Google Cloud projects is the layout for a customer who has one data handling arrangement and also wants HIPAA readiness on Claude Models on Google Cloud (Anthropic managed). The new organization must have active negotiated pricing with Anthropic in its own right. The split is needed because enabling HIPAA readiness, a permanent setting, in the Claude Console requires an organization without that arrangement, which is zero data retention (ZDR), available on request.